A platform engineer, Sofia, wrote a small helper that fetches temporary AWS keys and prints them. It works in her shell, where it first asks which role to use. She wants Claude Code on Amazon Bedrock to call it, without the keys scrolling across her screen.

A command that prints credentials goes in the `awsCredentialExport` setting of the Claude Code settings file. Claude Code captures whatever the command outputs and does not display it, so the keys stay off the screen. The command also runs without a terminal, or TTY, on standard input, standard output and standard error. Sofia's role question relies on a terminal that will not be there, so she rewrites the helper to run with no prompt and emit the credentials as JSON. For a command that instead modifies the `.aws` directory and shows a URL or code, Claude Code offers `awsAuthRefresh`.